**The starting point decides whether less effort pays**

A setting that saves money on one baseline can fail on another. From Claude Sonnet 5 at its default effort, which passed 79.5% of held-out tau2-bench retail tasks at $0.062 USD each, turning effort down gave 77.2% where 78.9% was required, and the saving fell short of the 15% gate. The same move had been accepted for Claude Opus 5. Nothing else survived either, so about 19 evaluation runs and $120 USD left the configuration untouched. The setting was `low` effort, tested in Anthropic's second search with the Claude API skill's `hillclimb` command on September 6, 2026.